`description` is an optional body parameter of the Claude API's Update Service Account endpoint (`POST /v1/organizations/service_accounts/{service_account_id}`). It takes a string with a maximum length of 2000, or `null`. A string replaces the current description, and omitting the parameter leaves the description unchanged. Sending `null` clears it, after which the field is stored as an empty string:

```json
{ "description": null }
```